A QA engineer, Noor, needs a realistic mock reply for a test. The code under test looks up the credential store that her company's agents use, and her placeholder of `"id": "123"` looks nothing like what the service would send.

She can model the fixture on Anthropic's example response for Retrieve a Vault, the beta Claude API endpoint `GET /v1/vaults/{vault_id}`. A vault is the Claude Managed Agents object that stores credentials for agents during sessions. In that example, the `id` begins with `vlt_`, the `type` is the string `"vault"`, and `archived_at` is `null`:

```json
{
  "id": "vlt_011CZkZDLs7fYzm1hXNPeRjv",
  "archived_at": null,
  "type": "vault"
}
```

The full example also includes `display_name`, `metadata`, `created_at` and `updated_at`, which Noor adds to complete the mock.